On a Friday evening, Amara, a Core Maintainer of the Model Context Protocol (MCP) project, is told in `#security-disclosures` that a vulnerability is being actively exploited. She wonders whether passing it on can wait until Monday.

The clock is too short for that. The EU Cyber Resilience Act (CRA) sets short deadlines for the reports of the Linux Foundation CRA steward, which supports the MCP project. They start with an early warning within 24 hours and a fuller notification within 72 hours. As the notified Core Maintainer, Amara contacts the steward at steward@linuxfoundation.org and works with the steward from then on. Two moments also need to be written down: the advisory, if there is one, records when the project first learned of the problem and when the steward was notified.